A custom tool search implementation is the client-side alternative to Claude Platform's built-in tool search tool. The built-in tool runs on Anthropic's servers, in a regex or a BM25 variant, and lets Claude 4.5 and later models discover tools on demand. Using it is optional: a developer can implement the search on the client side, in the application's own code, in place of the server-side version.